Encrypted advice from an earlier turn reaches the executor model again when your application returns it to the Claude API untouched. With the beta advisor tool, an advisor model such as `claude-opus-5-6` replies in encrypted form, and on the following request the server handles decryption and places the guidance in the executor's prompt. That variant is named `advisor_redacted_result`. The rule is identical for every advisor model: each later request carries the complete assistant content, including every `advisor_tool_result` block exactly as received.